**tres-rollup-rules: the listing table**

The tres-rollup-rules skill in the TRES Finance plugin for Claude Code fixes the format for showing existing rollup rules, which are rules that merge repetitive sub-transactions into daily or monthly entries. Claude is told to present a numbered markdown table with these columns: Name, ID, Status, Interval, Date range and the key rule filters. The date range reads "indefinite" where no range applies. The filters shown are wallet, asset, direction, fees and any optional filter the rule has.